# Code review: device-code endpoints for a Claude Desktop bootstrap server

**Context.** The team deploys only `bootstrapUrl` (`https://boot.example.corp/bootstrap`) through MDM, so Claude Desktop will discover the endpoints via RFC 8414 and run an RFC 8628 device-code grant against the bootstrap server, the HTTPS service that returns each user's configuration. The goal is a single sign-in for configuration and inference.

Submitted discovery metadata:

```json
{
  "issuer": "https://boot.example.corp",
  "token_endpoint": "https://idp.example.com/oauth/token",
  "device_authorization_endpoint": "https://boot.example.corp/oauth/device"
}
```

Submitted device authorization response, abbreviated:

```json
{
  "user_code": "ABCD-EFGH",
  "verification_uri": "https://idp.example.com/activate"
}
```

**1. Blocking: `token_endpoint` is off-origin.** Claude Desktop rejects metadata unless every endpoint URL shares the `bootstrapUrl` origin. Move it to `https://boot.example.corp/oauth/token`. The issuer is right: the `/bootstrap` suffix is stripped, so the document belongs at `https://boot.example.corp/.well-known/oauth-authorization-server`.

**2. Blocking: the verification URL belongs to the upstream provider.** This is the page the app opens in the browser while it shows the user code. Both `verification_uri` and `verification_uri_complete` must be on the bootstrap origin, so host an activation page there and federate behind it. The full response also carries `device_code`, `interval` and `expires_in`.

**3. Check the single sign-in conditions.** The bearer is reused for inference when `inferenceGatewayBaseUrl` shares the `bootstrapUrl` origin and `inferenceCredentialKind` is `interactive`. Confirm the configuration response meets both.

**4. Suggestion: issue a refresh token.** When the gateway shares that origin, the token response may include `refresh_token` and, optionally, `refresh_token_expires_in` in seconds. Claude Desktop then renews a nearly expired access token during use by sending an RFC 6749 `grant_type=refresh_token` POST to `token_endpoint`. To revoke, reply `400` with `{"error":"invalid_grant"}`, which forces a fresh sign-in. A launch with an already expired access token still prompts the user.